**Ten minutes versus a month**

Ten minutes and one month are the two time spans attached to the practice profile in Anthropic's ip-legal plugin, from the claude-for-legal repository. The first is the setup said to produce a working profile, meaning a usable record of how the user's IP practice runs. The second is the period of use said to produce a profile that reads as though the user had authored it. Both figures are claims made by "Your practice profile learns," the note that ends the plugin's cold-start-interview skill.